After a regional weather service pointed its alert rewriter at Claude Fable 5.2, a developer noticed that the fixed 600-token instructions were now being stored for reuse between calls. On Claude Opus 4.8 that never happened, and the only edit had been the model ID.

Prompt caching has a minimum cacheable prompt length, and it differs by model. Claude Opus 4.8 needs 1,024 tokens. Claude Fable 5.2 needs 512, half as many. The 600-token instructions were too short for the old model and are long enough for the new one, so they can create cache entries with no code changes required.

Anyone migrating from Claude Opus 4.8 to `claude-fable-5-2` should review prompts that sit near the minimum. A prompt of 512 tokens or more can begin creating cache entries, while a shorter one still can't be cached.